**Q: Comparing Claude Sonnet 5.6 with Claude Opus 5.6. How many documents am I reading?**

Just one. Anthropic covers both models in a combined document titled the Claude Opus 5.6 and Sonnet 5.6 System Card. A system card is the detailed documentation for a Claude model or group of models, and this one lives at:

https://www.anthropic.com/document/claude-opus-5-6-sonnet-5-6-system-card

Both model names appear in the address, with Opus first, and the path includes a `/document/` segment. Whether your interest is Claude Sonnet 5.6, Claude Opus 5.6 or the two side by side, that link is the one to open. It is also listed on the Model cards page of the Claude Platform documentation.